**How `respx` mocks a client built on `httpx2`**

For `respx` to mock the Anthropic Python SDK's client, the anthropic-sdk-python test suite redirects the name `httpx` so that importing it yields `httpx2`. Contributors should not carry that habit into other code: outside the tests the rule is to write `import httpx2`, with only vendored files aliasing it. The redirection in the tests is done by `tests/_alias_httpx.py`.